Fatima spends an afternoon testing her Wi-Fi and signing out and back in, because VS Code told her to check authentication and network connectivity. Nothing is wrong with either, and her project has slow hooks.

The wording itself is the clue:

```text
Subprocess initialization did not complete within 60000ms — check authentication and network connectivity
```

Claude Code startup timeouts contained this text, with the default limit, before VS Code extension v2.1.304 and TypeScript Agent SDK v0.3.304. In those versions all hook time counted toward the limit within which the launched Claude Code process had to report ready. Anyone who sees this wording is on an older release and should update: the extension for VS Code users like Fatima, or the SDK for an Agent SDK application.